A game developer has written a reusable routine for Claude Code that inspects asset files. He wants it to run apart from his main conversation, under a particular kind of agent, and he finds his line of permitted tools hard to read.

Claude Code 2.1.0 added three skill features that fit. First, skills and slash commands can run in a forked sub-agent context when the skill's frontmatter, its settings block, contains:

```yaml
context: fork
```

Second, skills gained an `agent` field, which specifies the agent type used for execution. Third, the frontmatter `allowed-tools` field began accepting YAML-style lists, which the changelog says makes for cleaner skill declarations. He adds `context: fork`, names the agent type in `agent`, and rewrites `allowed-tools` as a list.